A Claude Managed Agents (beta) session that both mounts a GitHub repository and uses the GitHub MCP server receives GitHub credentials in two locations. Authentication for the MCP server comes from a vault, the store for MCP credentials, named in `vaultIDs`. The mounted repository gets a token of its own inside its `resources` entry. In the PHP SDK, that entry has the type `github_repository` and the token's key is `authorization_token`.

```php
$vaultIDs = [$vault->id]; // passed as vaultIDs: to sessions->create

$resources = [[           // passed as resources: to sessions->create
    'type' => 'github_repository',
    'url' => 'https://github.com/org/repo',
    'mount_path' => '/workspace/repo',
    'authorization_token' => 'ghp_your_github_token',
]];
```